A browser task sometimes stops at a login screen, and the person running it may not want Claude to read their password. On a Mac, a password manager can handle that step: 1Password enters the credential into the web page itself, which keeps both the password and any one-time code out of Claude's view while the task continues in the Claude in Chrome browser extension. This integration is called 1Password for Claude. It is limited to macOS users, and Team and Enterprise organizations start with it switched off.